Starting remote support faster is one aim of bringing an IT team's Resolve environment into Claude: the session is arranged and the invitation sent while the technician stays in the conversation. This claim comes from the Claude marketplace listing for the LogMeIn Resolve connector, whose set of tools also contains `close_remote_support_session`.